**Decision Guide: Dashboard or App in the Databricks Plugin for Claude**

Three skills in the Databricks plugin for Claude deal with putting data on a screen. The choice among them depends on whether the goal is a managed dashboard, an application, or the design of an application's screens.

**Is the work a dashboard?** The skill for creating Databricks AI/BI dashboards is `databricks-aibi-dashboards`. Its description is firm about when it applies: it must be used when creating, updating or deploying Lakeview dashboards, and the stated reason is that Databricks dashboards have a unique JSON structure. The same description carries a warning marked CRITICAL that all SQL queries must be tested.

**Is the work an app?** Building on the Databricks Apps platform falls to `databricks-apps`. It is meant for requests to create data apps, analytics tools or custom interactive visualizations. Its description also draws a boundary: a plain "create a dashboard" request means a managed AI/BI (Lakeview) dashboard.

**Is the work the user experience of an app's data screens?** That belongs to `databricks-app-design`, which designs the UX of data screens in custom-code Databricks Apps written with AppKit/React. The screens it covers include KPI/overview pages, reports, charts, tables and Genie/chat data assistants, and it maps them to concrete AppKit components.

| Request | Skill |
|---|---|
| Update or deploy a Lakeview dashboard | `databricks-aibi-dashboards` |
| Build an analytics tool on Databricks Apps | `databricks-apps` |
| Design a KPI page for an AppKit/React app | `databricks-app-design` |